**Code review: header handling in an MCP server (Python)**

This hand-written Python helper checks requests on the Model Context Protocol (MCP) Streamable HTTP transport. The review measures it against SEP-2243, created 2026-02-04, which mirrors body fields into headers. That SEP is Final and historical; the current specification is the authority for shipping code.

```python
def check(headers, body):
    if headers["Mcp-Method"].lower() != body["method"].lower():
        return False
    if headers["Mcp-Name"] != body["params"]["name"]:
        return False
    return headers["Mcp-Param-Region"] == "us-west1"  # grants access
```

**Comment 1: case is ignored in the wrong place.** Here `headers` is a plain dict, so the lookup fails for `mcp-method: tools/call` and `MCP-METHOD: tools/call`. The server MUST accept both, since header names are case-insensitive. The values are the opposite: lowercasing them lets `Mcp-Method: TOOLS/CALL` through, and the server MUST reject it because method values are case-sensitive. Normalize the names and compare the values exactly.

**Comment 2: whitespace is not trimmed.** With `Mcp-Name:  foo ` and a body of `"params": {"name": "foo"}`, the second comparison fails if the padding is still present. The server MUST accept this request, trimming per the HTTP spec.

**Comment 3 (blocking): the last line trusts a header.** `Mcp-Param-Region` is copied from a tool call argument, which an LLM or a malicious client may have shaped. Neither servers nor intermediaries may treat such a value as trusted input for a security-sensitive decision. A region name, like a tenant ID, implies access to a resource and MUST be checked independently against the authenticated user's permissions first. If the header is later used to grant elevated privileges, it MUST NOT be the sole basis without server-side enforcement of rate limits and quotas.